Screenshots or page text, captured by a browser that the application itself drives and handed to Claude as tool results, are the route to content that only a real browser can reach. That includes sites built dynamically by JavaScript and pages requiring clicks or form entry. On Claude Platform this arrangement is the browser use tool, a client tool. It is the option to consider for such pages because the web fetch tool, which retrieves webpages and PDFs by URL, currently lacks support for JavaScript-rendered websites.